**Claude Platform on AWS seems to involve two consoles plus IAM. Which admin job lives where, and how is usage charged?**

Here is the split for a Claude Platform on AWS organization:

| Task | Where |
| --- | --- |
| Set spend limits | Claude Console |
| Request higher rate limits | Claude Console |
| Generate API keys | AWS Console |
| Manage organization membership | AWS IAM |

Charges come through AWS Marketplace, and usage is billed in Claude Consumption Units rather than drawn from prepaid credits. Two rows differ from what Claude Console habits suggest: keys for this platform are not generated in the Claude Console, and members are not managed there either. Spend limits, despite AWS handling the bill, stay on the Claude Console side.